**How plugin MCP tools come to be available in Claude Code**

Tools named in the form `mcp__plugin_...__...` appear in Claude Code only after four earlier steps. The plugin has to load first, and its Model Context Protocol (MCP) configuration is then parsed. The third step depends on the server type: a stdio server has its local process started, while a Server-Sent Events (SSE), HTTP or WebSocket server has a connection established. Discovery and registration of the tools follow. This five-step sequence is the lifecycle given by the plugin-dev plugin's mcp-integration skill.